Apache 2.0 is the license of the Claude API SDKs and the `ant` CLI from the first versions that use API version `2026-10-21`. Examples are 2.0.0 of the `ant` CLI, 2.0.0 of the Python `anthropic` package, 1.0.0 of the TypeScript `@anthropic-ai/sdk` package, and 13.0.0 of the C# `Anthropic` package. Earlier versions remain under the MIT License. The change calls for no code edits, though anyone tracking dependency licenses should update the entries.